A recruiting platform is moving its résumé-screening agent over to the `multiagent_20261001` type in Claude Managed Agents (beta). The team's config generator writes `null` for any option nobody filled in, and the engineers read `null` as "not in use."

For dynamic workflows, the feature that lets an agent start runs for many-piece jobs, that reading fails. Switching an existing agent to `multiagent_20261001` with `workflows: null` turns workflows on. So does switching with `workflows` left out, and creating a new agent of this type follows the same rule in both cases.

The safer habit is to write the `workflows` setting out every time, even when the default is what the team wants. If the screening agent should not start runs, the switch includes:

```json
"workflows": {"type": "disabled"}
```

If it should, it also needs a conditional system-prompt line saying when to start one.